**Q: Am I right that Gradial thinks the bottleneck for big marketing teams is getting work executed, not coming up with content?**

Yes, that is how Gradial co-founder Anish Chadalavada frames it. In Anthropic's case study of the company, he said: "Enterprise marketing teams don't have a creation problem. They have an execution problem." He added that "existing software tools don't understand or integrate with the workflow context needed to solve it." Gradial's product follows that view: it is an AI-native platform that executes the operational work between a marketing brief and a live campaign, with agents handling content authoring, asset tagging, governance, QA and AI search optimization.